Decision-making judgment at one of America's largest privately held companies used to be coached one person at a time, by a team of coaches working from the company's operating principles. To widen access to that way of thinking, the judgment was codified in a public Socratic coaching app, which was the work of Tribe AI. When Anthropic interviewed her, Tribe CEO Jaclyn Rice Nelson said the firm was then using Claude to bring the same judgment into every employee's daily work.